Two things must be in place to run the complete entity onboarding in the TRES Finance plugin for Claude Code: the TRES Finance MCP connector, and the full set of sub-skills that carry out the individual steps. The onboarding hands each of its 8 steps to a dedicated sub-skill, so all of them are required. These are the stated compatibility requirements of the tres-onboarding skill.